**Decision guide: which Valuecase App tool fits the question?**

The Valuecase App on the Claude marketplace provides Valuecase MCP, the connection between Claude and a Valuecase workspace. Its listing says that a user does not need to switch tools in order to spin up a personalised space from a template, set custom properties, or filter Spaces. Spaces are the digital sales rooms and onboarding spaces held in the workspace. The guide below matches common questions to tools according to the tool names in the listing.

**When the question is about a template**
- To fetch the template, the matching name is `get_template`.
- To see the space properties that go with a template, it is `get_template_space_properties`.

**When the question is about properties without reference to a template**
- The tool named for listing them is `list_space_properties`.

**When the question is about activity in an existing space**
- Action plans point to `list_space_action_plans`.
- Submitted forms point to `list_space_form_submissions`.
- Existing comments point to `list_space_comments`.
- A new comment points to `create_space_comment`.

**When the question is about ownership**
- The relevant name is `list_space_owners`.

Two pairs are easy to confuse. Both `get_template_space_properties` and `list_space_properties` end in `space_properties`, but only the first mentions a template. Likewise `list_space_comments` and `create_space_comment` share a subject, but one is named for listing comments in the plural and the other for creating a comment in the singular.